**Our sales team wants Agent Skills. Should we build one big do-everything Skill or a bunch of little ones?**

Start small. Narrow Agent Skills tied to one workflow each are the recommended starting point, ahead of broad, multipurpose ones. When patterns emerge across the organization, consolidate related Skills into role-based bundles. For sales, the progression could look like this:

- Start: `formatting-sales-reports`, `querying-pipeline-data`, `updating-crm-records`
- Consolidate: `sales-operations`

Let evaluations set the timing. Merge only when the consolidated Skill's evaluations confirm that it performs equivalently to the individual Skills it replaces. Until `sales-operations` meets that bar, keep the three narrow Skills.